# Code review: an environment file for Claude Code on Amazon Bedrock

**Context.** A team runs Claude Code against Amazon Bedrock with Opus 4.5. The pull request updates their shared environment file for version 2.1.359, released January 5, 2027. It deletes `CLAUDE_CODE_ALWAYS_ENABLE_EFFORT` and leaves one line:

```bash
export CLAUDE_STREAM_IDLE_TIMEOUT_MS=300000
```

**Comment 1: the five-minute cut is incomplete.** The stated goal is to cut a reply at 5 minutes. On Amazon Bedrock, 2.1.359 changed this value so that it no longer cut, on its own, a reply that was still getting keep-alive pings. That case also needs `CLAUDE_ENABLE_BYTE_WATCHDOG=0`. Related to those pings, the release made `--include-partial-messages` on Bedrock include `ping` keep-alive events, which are safe to ignore.

**Comment 2: the deletion is right, but Opus 4.5 needs a replacement.** The release removed `CLAUDE_CODE_ALWAYS_ENABLE_EFFORT` because effort became on by default. Opus 4.5 on Bedrock, Vertex AI or the gateway is the exception, and it takes `CLAUDE_CODE_MODEL_CAPABILITIES=claude-opus-4-5=effort`.

**Comment 3: the team's `PostToolUse` hook reads command output.** A `PostToolUse` hook runs after a tool call. On Bedrock, Vertex and Foundry, and with telemetry off, 2.1.359 changed its timing: when the user's message moved a command to the background, the hook ran before that command ended and got no output. `CLAUDE_CODE_DISABLE_BACKGROUND_TASKS=1` keeps commands in place.

**Suggested version:**

```bash
export CLAUDE_STREAM_IDLE_TIMEOUT_MS=300000
export CLAUDE_ENABLE_BYTE_WATCHDOG=0
export CLAUDE_CODE_MODEL_CAPABILITIES=claude-opus-4-5=effort
export CLAUDE_CODE_DISABLE_BACKGROUND_TASKS=1
```